**Q: Our government office wants Anthropic to take down some content. I assumed we'd file it the way ordinary users do. Is that right?**

No, government takedown requests have their own route. Governmental submissions asking Anthropic, the company that makes Claude, to remove content go through its designated email contact for authorities and regulators. The Claude Help Center article "Point of Contact for Authorities and Regulators" lists that address. The route you had in mind, Anthropic's Illegal Content Reporting mechanisms, is the one for user requests for content removal. The sender decides the channel: a government authority or regulator emails the designated contact, while a user relies on the reporting mechanisms.